**Does the Claude Code usage report break out cached tokens, or is it only input and output?**

Cache activity gets its own counts. In a record from the Claude Code Usage Report (beta endpoint `GET /v1/organizations/usage_report/claude_code`), every entry in `model_breakdown`, the per-model array, has a `tokens` object with four numbers:

- `cache_creation`: cache creation tokens consumed by the model
- `cache_read`: cache read tokens consumed by the model
- `input`: input tokens consumed by the model
- `output`: output tokens generated by the model

For example, an entry for `claude-sonnet-5-5` might contain:

```json
"tokens": {
  "cache_creation": 890,
  "cache_read": 3420,
  "input": 23100,
  "output": 5680
}
```

These counts apply to one model, so a record that lists two models has two `tokens` objects.